**Which headers does the Managed Agents thread lookup take?**

*I'm writing my own small HTTP wrapper around the Claude API and have reached the call that fetches a session thread. What headers are defined for it, and what types should I give them?*

The beta Get Session Thread endpoint (`GET /v1/sessions/{session_id}/threads/{thread_id}`) lists three headers, and all three are marked optional:

- `anthropic-version` is a string.
- `anthropic-beta` is an array of AnthropicBeta values.
- `anthropic-workspace-id` is a string.

Note that `anthropic-beta` is the only array, so model it as a list in your wrapper. Although they are listed as optional, the documented curl calls always include `anthropic-version: 2026-10-21` and `anthropic-beta: managed-agents-2026-04-01`. The example for Claude Platform on AWS sends `anthropic-workspace-id` too.